A operations director at a growing clinic group is tired of chasing the paperwork that lets new doctors get credentialed, licensed, and enrolled with insurers. She hears that a company handling this work also uses an AI teammate internally and wants to know which one. The company is Medallion, which automates provider credentialing, licensing, and payer enrollment for healthcare organizations. Medallion appears in Anthropic's article "How healthcare organizations use Claude Tag," dated September 14, 2026, as one of three profiled companies, alongside Insight Health and Tennr. Claude Tag, in beta at that date, brings Claude into Slack as a teammate. Medallion uses it to answer engineers' questions about payer rules, while Insight Health uses it for incident response and Tennr for maintaining internal tooling.